Message threads, the beta Claude Messages API feature for sending only new messages on each turn, work with twenty models:

- Fable: `claude-fable-5-2`, `claude-fable-5-1`, `claude-fable-5`
- Mythos: `claude-mythos-5-2`, `claude-mythos-5-1`, `claude-mythos-5`, `claude-mythos-preview`
- Opus: `claude-opus-5-6`, `claude-opus-5-5`, `claude-opus-5`, `claude-opus-4-8`, `claude-opus-4-7`, `claude-opus-4-6`, `claude-opus-4-5-20251101`
- Sonnet: `claude-sonnet-5-6`, `claude-sonnet-5-5`, `claude-sonnet-5`, `claude-sonnet-4-6`
- Haiku: `claude-haiku-5-5`, `claude-haiku-4-5-20251001`

Any of these IDs can be the `model` value on a request that uses the `thread` parameter.